A hospital supplier routes all model traffic through its own authenticating proxy, and employees log in to everything with the company identity provider. The help desk asks what staff will see in Claude and whether to expect repeated login tickets.

Identity provider sign-in (`inferenceIdpOidc`) is the approach for this setup in Claude Desktop on third-party inference (3P) with Amazon Bedrock. Users authenticate with the organization's identity provider, and the proxy calls Amazon Bedrock with its own AWS credentials. At first launch, the app shows a sign-in page, and the user signs in at the identity provider. When the token expires, the app renews it silently. A new prompt appears if that renewal fails, which is the case the help desk should be ready to explain.